# Architecture Decision Record: SDK or Raw HTTP for Our Plugins API Client

**Status.** Accepted.

**Situation.** Our Java service reads the plugin inventory of our Claude Enterprise organization through the Plugins API and groups plugins by `content_scan.reason`, the string giving the reason attached to a plugin's content scan.

**Option A: raw HTTP.** We would send `x-api-key` and `anthropic-version: 2026-10-21` on every request, and add `content-type: application/json` to any request with a JSON body. Every header would be under our control.

**Option B: the Java SDK.** The endpoints are reached through `client.organization()`, the same form Rust uses. C# and Go write `client.Organization`, PHP writes `$client->organization`, Python writes `client.organization`, and the `ant` CLI uses `ant organization`. The SDK and the CLI supply `anthropic-version` without our help. Following Anthropic's examples, the Enterprise Admin API key would come from `ANTHROPIC_API_KEY`.

**Decision.** We chose option B and accept two consequences.

1. *Paging.* Where the SDK fetches further pages for us, `.limit()` sets how many results come in each page and does not bound the total. Any overall cap has to be counted in our own loop. The parameter is `Limit` in C# and Go and `limit` elsewhere.
2. *Reason strings depend on a header.* A request carrying the beta header `anthropic-beta: ce-plugins-2026-09-01` receives hyphenated values such as `credential-exposure`. Without it, the value is `credential_exposure`. Some SDK and `ant` CLI releases send that header automatically, so upgrading to a release that does not send it changes what we receive.

**Mitigation.** The service replaces hyphens with underscores in `content_scan.reason` before grouping, so both spellings fall into one bucket.